# Configuration review: a hospital IT team's Claude Tag rollout plan

The plan under review is for Claude Tag, the Claude app that works in Slack channels, at a healthcare organization on the Enterprise plan. Claude Tag isn't covered by Anthropic's Business Associate Agreement, so the review checks that protected health information (PHI) can't reach Claude.

> **Item 1.** Save the issue tracker credential on the **Claude's connectors** tab today and decide on channels next week.

Change the order. A service's first credential added from that tab is on in every workspace and channel as soon as it's saved. Claude Tag connectors are how Claude signs in to outside tools from a channel, so work out the narrower reach before adding one.

> **Item 2.** Put the connectors in a bundle and add it to the **Slack** page.

The bundle is right and the location is wrong. Settings on the **Slack** page cover every channel in every connected workspace. Add the bundle only to the approved channels that need it, so no connector lands in a channel it wasn't reviewed for.

> **Item 3.** Leave direct messages on for convenience.

Reject. In a one-to-one direct message from a member who has connected a Claude account, Claude runs on that member's own account and can use their claude.ai connectors, such as email or calendar. An Owner should keep **Allow direct messages** off.

> **Missing item.** The plan has no review step for personal connectors in channels.

Add one, since the Enterprise plan offers it. At `claude.ai/admin-settings/claude-tag`, under **Claude's access**, select **Personal connectors** and turn on **Require human review of every message that uses personal connectors**. Each result is then reviewed by a member before posting.